To learn how much of a response's billed output went to thinking, a developer using Anthropic's Messages API reads one value from the response's usage data. A developer who streams the response has to wait for the final `message_delta` event, because the breakdown is delivered only there. The value is a count of thinking tokens among the billed output tokens, and it sits at this path:

```
usage.output_tokens_details.thinking_tokens
```